**`client.Beta.Tunnels.Archive` (Anthropic Go SDK, beta)**

`client.Beta.Tunnels.Archive` archives the tunnel whose ID it is given. Its arguments are a context, a `tunnelID` string and an `anthropic.BetaTunnelArchiveParams` value. The underlying request is POST /v1/tunnels/{tunnel_id}/archive, and the method returns `*anthropic.BetaTunnel` and an error. The Tunnels service in the Go SDK does not include a `Delete` method or an `Update` method.

```go
var body anthropic.BetaTunnelArchiveParams
tunnel, err := client.Beta.Tunnels.Archive(ctx, tunnelID, body)
```